`/ip-legal:portfolio --add`, in the ip-legal plugin of Anthropic's claude-for-legal repository, continues after the details of a new asset have been captured. The portfolio skill has Claude compute the asset's next deadlines using the skill's rules. If the rules for the asset's jurisdiction aren't built in, Claude walks through the `custom_rules` capture flow, which collects them from the user. The asset is then appended to `assets:` in `portfolio.yaml`, the file that holds the portfolio register.